**Q: We have an internal help bot on Claude Sonnet 5.5 at `low` effort, and I'd love a "think harder" button for the occasional nasty question. How would I wire that up so the rest of the chat stays quick?**

Use two per-message effort changes, a beta feature that adjusts how much Claude Sonnet 5.5 thinks partway through a conversation while keeping the prompt cache. When someone presses the button:

1. Add a change to `high` before the user's hard question.
2. Let Claude answer.
3. Add a change back to `low`.

Step 3 matters because a change persists across later turns until another one replaces it, so skipping it leaves the session at `high`. The bot must run with adaptive thinking. Under the `between_tools` setting, which disables up-front thinking, these changes return a 400 error.